Overnight, the help desk at a ski resort watches alerts for the concierge chatbot and forwards them. Two engineers do the actual investigating by day. The question is which of Anthropic's files each group should reach.

For the Case bucket in Enterprise Frontier Safeguards (beta) on Claude Platform, Anthropic recommends splitting access by prefix, so that people who triage alerts don't see prompts and responses:

| Prefix | Triage | Reviewers |
| --- | --- | --- |
| `review-cases/` | Read | Read |
| `review-notices/` | Read | Read |
| `transcripts/flagged/` | None | Read |
| `review-responses/` | None | Write |

The help desk takes the triage role. It can read Safety Cases, Anthropic's requests to investigate messages, and Safety Notices, Anthropic's messages about them. The engineers are the reviewers, and only they open Transcripts, the copies of the messages, and write response files.